**Q: First time calling Claude from code. Do I have to write my API key into the script, or is there another way?**

There are two ways to supply an Anthropic API key. You can pass it directly when initializing the Anthropic client, or you can set it as an environment variable named `ANTHROPIC_API_KEY`, which keeps the key out of the script itself. Both methods appear in the graded evaluation answers of the Claude Cookbook retrieval augmented generation guide, published July 2, 2024, where an answer listing them was marked correct.

If you are following that Python guide, note that the Anthropic key is separate from the embedding key. Voyage AI, which generates the embeddings, has its own key, read from `VOYAGE_API_KEY`.